**The Anthropic PHP SDK's versioning policy in brief**

The Anthropic PHP SDK, which gives PHP 8.1.0+ applications access to the Claude API, numbers its releases by SemVer (semantic versioning) conventions. Its policy adds a specific statement about PHPDoc type definitions, the types written in documentation comments that do not take effect at runtime. When those definitions are improved, the package treats the improvement as a non-breaking change.